**Thinking budgets and `temperature` are rejected by Claude Sonnet 5.6**

Thinking budgets and sampling parameters such as `temperature` return errors on Claude Sonnet 5.6. Messages API code that comes from Claude Sonnet 4.6, Claude Sonnet 4.5, Claude Sonnet 4, or Claude Haiku 4.5 therefore has two edits to make. Sampling parameters are removed. A thinking budget is replaced with an effort level, set in `output_config.effort`, whose default on this model is `medium`:

```json
{"output_config": {"effort": "medium"}}
```